**Which model makes Claude usage credits last longer**

Once a Pro, Max, or Ultra subscriber passes an included limit and Claude switches to usage credits (pay-as-you-go billing at standard API rates), the tokens processed are charged against the balance. Opus models carry higher token costs than the alternatives. To spend less while still getting excellent performance, the advice for most tasks is to select either the most recent Sonnet model or the most efficient Haiku model.